**Decision Guide: Checking Whether Pinegap Matches a Research Role**

Pinegap is a plugin in the Claude marketplace and an AI-powered platform for equity research. An investment professional who is thinking of adding it to Claude can compare its listing with their own work by asking four questions.

**Does the role match?** According to its listing, Pinegap is aimed at buy-side equity analysts and portfolio managers, meaning people who research and manage stocks for firms that invest money. The firm types it names are hedge funds, mutual funds and RIAs (registered investment advisers).

**Does the stage of research match?** Pinegap's listing says that the platform helps power day-to-day fundamental research workflows. It names idea generation, ramping up on new companies and ongoing maintenance research as parts of that range.

**Are watchlists part of the work?** The plugin has three tools for them, called `watchlist-create`, `watchlist-list` and `watchlist-update`.

**Do governance and management topics come up?** Five of Pinegap's tools carry names from those areas: `proxy-review`, `proxy-voting`, `red-flag-governance`, `executive-bios` and `management-compensation-drivers`.

Take a portfolio manager at a mutual fund who keeps watchlists and follows proxy votes. The role and the firm type both appear in Pinegap's stated audience, the three watchlist tools relate to the first activity, and `proxy-review` and `proxy-voting` are named for the second. That manager would find the "Add to Claude" link at claude.com/marketplace/plugins/pinegap.